`ProspectorContact` is the object that the Common Room plugin's prospect skill has Claude search for new people in List Mode, where a seller brings a list to qualify. The lookup uses `fullName` and `companyDomain`, and it is made when a row has both. The skill states that Common Room's Prospector can't be searched by email or LinkedIn URL alone, so such rows are labeled "not looked up". Rows that are searched but not found stay in the list with a label.